**Q: I write a lot of Kafka producer and consumer code. Is there a Claude plugin aimed at people like me?**

Yes. The Streaming Skills Plugin, listed in the Claude plugin marketplace on claude.com, is meant for developers who build streaming applications. Its listing describes it as "Skills for streaming application developers, covering Kafka and Flink client libraries and Schema Registry". Kafka client work therefore falls inside its stated scope, as do the client libraries for Flink and Schema Registry. The marketplace page has an "Add to Claude" link and a list of included skills, several of which are specific to Confluent Cloud.